**Choosing an authentication method for verified Claude access**

An admin picking how users authenticate to a cloud provider for Claude may be tempted by a long-lived credential or a sign-in that several people share. Neither fits one access program's rules: approved users each have to sign in under their own identity, and long-lived cloud credentials aren't allowed. When the credential rule applies to Defense Access is explained in the program's own article. The rules are worth checking ahead of the authentication decision, and they are the security requirements of the Cyber Verification Program (CVP).